"What do I add to the build so that this compiles?" asks a contractor who is extending a parking-garage management tool. The project is Java, its Gradle build script is written in Kotlin, and the new feature asks Claude to turn gate-sensor logs into a readable shift report. Pasted client code fails because the project has no Anthropic classes yet.

The missing piece is the Anthropic Java SDK, Anthropic's library for calling the Claude API from Java. Its group is `com.anthropic` and its artifact name is `anthropic-java`. In Gradle's Kotlin DSL, version 3.27.0 takes one dependency line:

```kotlin
implementation("com.anthropic:anthropic-java:3.27.0")
```

That artifact provides `AnthropicOkHttpClient`, the class used to create a client, and it requires Java 8 or later. Cloud platform integrations and the client-side MCP helpers are not part of it; those ship as separate add-on artifacts.